Written instructions for an AI automation can leave gaps that show up once the system meets real cases. For that reason, the Claude Academy course AI Fluency for Small Businesses has learners run their automation on real examples and repeat the testing in rounds. This iterative, real-world testing is how the lesson "Tying it all together" has learners practice the 4D Framework dimension called Discernment.